**Do added Docker Compose hosts sync the new certificate on their own once setup adds a CA? Claude Enterprise MCP tunnel.**

Getting it to them is a step you perform. After the first host is serving the certificate from the certificate authority (CA) that setup added, copy that new certificate to every host you added. A single-host install has nothing to copy.

Don't run setup on the added hosts as a shortcut: there it can add a second CA to the tunnel and replace that host's certificate. Hold the tool call test until each added host has the new server certificate. A research preview tunnel must be on release 3.0.0 or later for these instructions to apply.